**Q: I administer our Egnyte account. I assumed that connecting the Egnyte MCP server to Claude means it bypasses Egnyte's permissions with some private back door. Is that how it works?**

No, its Claude marketplace listing describes the opposite. The listing states that the Egnyte MCP server "wraps Egnyte’s public APIs and enforces native permissions, compliance rules, and audit logging." The server is therefore built on the APIs that Egnyte makes public, and the listing names three controls that it enforces: native permissions, compliance rules, and audit logging. These are the listing's claims about the server, which it presents as a way for AI agents to search, retrieve, and analyze content stored in any Egnyte domain.